A `text` content block holds Claude's answer in the last response of this Messages API tool loop. The response comes after the request that delivered the `tool_result`, the block with the weather tool's output. Its `stop_reason` is `end_turn`, which ends the loop. The example below is from `claude-opus-5-6`.

```json
{
  "id": "msg_018gCsTGsXkYJVqYPxTgDHBU",
  "role": "assistant",
  "content": [{ "type": "text", "text": "Bring a windbreaker, sunglasses, and water." }],
  "model": "claude-opus-5-6",
  "stop_reason": "end_turn",
  "usage": { "input_tokens": 720, "output_tokens": 41 }
}
```